`<project>-ws-<session-id>` is the naming pattern of each session's `/workspace` volume in a Docker Compose deployment of self-hosted Claude Managed Agents. A filter on the label `cma-server.workspace=true` lists these volumes:

```bash
docker volume ls --filter label=cma-server.workspace=true
```

Running `docker volume inspect <name>` on one of them shows when it was created. That date is useful in a database restore, where the sessions created since the backup are the ones whose files are at risk.